**Windows user clicked "Relaunch to update" in Claude Desktop and the app just closed. Broken?**

No, that can happen. In a third-party (3P) deployment with `disableAutoUpdates` set, which stops automatic updates so that IT installs new versions, Claude Desktop on Windows shows **Relaunch to update** for installs from the `.msix` package. It appears once the open app finds a newer version on the device.

Clicking it closes Claude Desktop. Windows may then open the newer version, but that isn't guaranteed. If the app stays closed, the user only has to open Claude Desktop again, and they get the newer version.